# Decision guide: Full content tracing and your data-handling arrangement with Anthropic

OpenTelemetry tracing for the Claude API has two content modes. Metadata only, the default, exports identifiers, timing, status, token counts, and text that you chose yourself, such as tool names and descriptions, without prompts or responses. Full content adds the prompts and responses. What you get from selecting Full content depends on your organization's arrangement with Anthropic. A destination below means a place that the API exports its spans to.

**If your organization has a HIPAA or FERPA data-handling restriction.** Destinations export metadata and nothing more, whichever mode they are set to. Three further items are withheld from them: `user.id`, the `custom_id` of batch requests, and refusal categories. The restriction doesn't reach spans that the Anthropic SDK emits in your application.

**If your organization has zero data retention and traces Messages API requests.** Full content remains available. The API keeps the exported content in memory only, and only until it has delivered it to the destination.

**If you trace Claude Managed Agents.** This product isn't eligible for zero data retention. Turning on OpenTelemetry leaves its data retention exactly as it was.

**Whenever prompts and responses do get exported.** The copy that reaches your observability platform is governed by that platform's access and retention settings. The in-memory handling described for zero data retention covers the API's side up to delivery, so the receiving platform needs its own review: confirm that who can access the content, and how long it is kept, meet your organization's requirements.